**Q: The Claude per-user cost report gives me only 20 users. How do I get the rest, and can I sort lowest first?**

Twenty is the default `limit` of the legacy `GET /v1/organizations/analytics/user_cost_report` endpoint (Claude Enterprise, `read:analytics` scope). You can set `limit` anywhere from 1 to 1000 rows. For later pages, copy the `next_page` value from the previous response into the `page` parameter. It is an opaque cursor, not a page number.

Ranking uses two parameters: `order_by` picks the metric (`amount` by default, or `list_amount`), and `order` picks the direction (`desc` by default, or `asc`). Lowest first by `list_amount` looks like this:

```
GET /v1/organizations/analytics/user_cost_report?starting_at=2026-03-01T00:00:00Z&limit=1000&order_by=list_amount&order=asc
```